**Practical ways to make AI disclosure routine across an organization?**

Two steps help. First, build AI diligence statements into your templates and workflows so that they are a standard part of the work instead of an afterthought. A diligence statement explains what AI did, what the person did and how the result was verified, and it affirms who is responsible for the output.

Second, recognize the good ones. Celebrate a thorough disclosure the same way you would celebrate a thorough methods section in a research paper. The comparison fits, since a diligence statement serves as the "methods section" for a collaboration with AI.